A farm cooperative's crop-report assistant files every rejected disconnect as "developer mistake, nothing changed." For most rejections the first half is right, but one case breaks the assumption.

`invalid_request` from the revocation endpoint of Claude Platform OAuth, a Beta Service, has two meanings. The first is a parameter fault:

- The request has none, or more than one, of `token`, `connection_id`, and `user_profile_id`.
- An ID is malformed.
- A credential is in the URL query string.

The second is that the user profile has too many connections for one request. Here the call might already have ended some of them, so "nothing changed" is unsafe to record. The assistant should end the rest individually, sending one request per `connection_id` (the `ocon_` ID returned by the code exchange) to `https://auth.claude.com/v1/oauth/revoke`.